**Porting notes: moving a Claude Managed Agents client from Python to another SDK**

Teams that rewrite a Python client for Claude Managed Agents (beta) in another language meet different spellings of the same fields. These notes cover tool confirmations and interrupts.

**Confirming a call.** A `user.tool_confirmation` event approves or rejects a tool call. It carries the ID of the tool call event and a result of `"allow"` or `"deny"`.

| SDK | ID field | Result field |
| --- | --- | --- |
| Python | `tool_use_id` | `result` |
| Java | `toolUseId` | `result` |
| PHP | `toolUseID` | `result` |
| C#, Go | `ToolUseID` | `Result` |

**Custom tools.** A custom tool is one that your own system runs. When its call has an `evaluated_permission` of `ask`, it takes the same confirmation event as any other tool, but allowing it is only the first half. The client then runs the tool and sends a `user.custom_tool_result`. That second event names the call through a different field, `custom_tool_use_id` (`customToolUseId` in Java, `customToolUseID` in PHP, `CustomToolUseID` in C# and Go).

**Detecting a pending interrupt.** Sending `user.interrupt` returns as soon as the event is queued. The session stays `running`, and the interrupt's `processed_at` (`processedAt` in Java and PHP, `ProcessedAt` in C# and Go) stays empty until the agent applies it. Port the emptiness check with care:

| Language | Empty value |
| --- | --- |
| Python, Rust | `None` |
| Ruby | `nil` |
| Java | `Optional.empty()` |
| Go | `time.Time{}` |
| Others | `null` |

**Reconnection.** If the target language is Python, TypeScript, or Go, consider the SDK's tool runners for production before porting a hand-written stream loop, because they reconnect for you. Writing the reconnection logic in your own code is the other option.